**Fields of the MCP Inspector CLI error envelope**

The error envelope, the JSON line that the MCP Inspector CLI writes to stderr on a non-zero exit, always contains `code` and `message`. The `code` is a stable name for the failure, such as `usage`, `auth_required`, `unreachable`, `tool_is_error`, `no_app`, `schema_unportable` or the catch-all `error`. Three more fields appear when known: `cause` holds the underlying error (a DNS failure, for instance), `status` holds the HTTP status, and `url` holds the URL. Query-string secrets in a URL are redacted.